**Every turn in Auto mode errors out for us, yet new Code sessions in Manual are fine. I thought the built-in safety check was supposed to step in if the server-side one failed?**

It doesn't take over after this kind of error. In Claude Desktop on third-party (3P), when all Auto mode turns fail and new Code sessions in **Manual** mode work, your LLM gateway, or the provider behind it, is rejecting the requests that ask for the provider's Auto mode review.

The cause is easy to miss because the messages users see name neither Auto mode nor **Server-side Auto mode checks**. They read like ordinary failures, for example `Credentials rejected`, `Authentication failed`, `Model isn’t available`, or `Server error`. The gateway needs to meet the requirements for the Auto mode review.